# Questions and Answers on Review Aspects and Agents in the PR Review Toolkit

**What can be passed to `/pr-review-toolkit:review-pr`?**
The command of the PR Review Toolkit plugin accepts seven review aspects: `comments`, `tests`, `errors`, `types`, `code`, `simplify` and `all`. Without an argument it falls back to `all`, meaning every applicable review.

**What does the pre-commit check cover?**
The suggested run before committing is `/pr-review-toolkit:review-pr code errors`, followed by fixing critical issues. The `code` aspect is a general review against project guidelines, the field of code-reviewer, which checks CLAUDE.md compliance, detects bugs and reviews general quality. The `errors` aspect looks for silent failures, the specialty of silent-failure-hunter, which also reviews catch blocks and checks error logging.

**How are comments and tests handled?**
The `comments` aspect concerns accuracy and maintainability, and comment-analyzer verifies comments against the code, identifies comment rot and checks documentation completeness. The `tests` aspect concerns coverage quality and completeness, and pr-test-analyzer reviews behavioral coverage, identifies critical gaps and evaluates test quality.

**When does `types` matter?**
It applies if new types were added. The type-design-analyzer agent analyzes encapsulation, reviews invariant expression and rates type design quality.

**What does `simplify` do?**
It targets clarity and maintainability. The code-simplifier agent simplifies complex code, improves readability and applies project standards while preserving functionality.

**What is suggested at later stages?**
Before creating a PR, stage all changes, run `/pr-review-toolkit:review-pr all`, address all critical and important issues and repeat specific reviews to verify. Once feedback arrives, make the changes, run targeted reviews based on it, verify the fixes and push.